**I'm on Windows. The EFS bucket apply command starts with `AWS_REGION=...`. How does that translate to PowerShell?**

The Enterprise Frontier Safeguards (EFS) Terraform commands are written for bash or zsh:

```bash
terraform init
AWS_REGION=us-east-1 terraform apply -var "bucket_name=<bucket name>" \
  -var "organization_id=<organization id>" -var "region=us-east-1"
```

In PowerShell, set the region first, leave `AWS_REGION=...` off each command, and turn each backslash into a backtick:

```powershell
$env:AWS_REGION = "us-east-1"
terraform init
terraform apply -var "bucket_name=<bucket name>" `
  -var "organization_id=<organization id>" -var "region=us-east-1"
```

Put your own region in place of us-east-1 if it differs. For `organization_id`, copy the Anthropic organization ID exactly. It is not your AWS Organizations ID.